**What to keep out of git in a plugin eval suite**

Running `claude plugin eval` on a Claude Code plugin leaves generated files behind every time, such as a report at a path like `my-plugin/evals/results/2026-09-10T17-02-11-482Z/report.html`. That output lands alongside your case directories and belongs in the plugin's `.gitignore`. The folder to list there is `results/` under `evals/`, that is, `evals/results/`.